Some companies require certain actions to be approved at a meeting instead of by written consent, and a corporate-legal user's practice-profile CLAUDE.md can record that limit in its written-consent scope. When it does, the restriction is meant to surface immediately, during the intake questions that come before precedent search and drafting. Raising the flag at that point is an instruction that the written-consent skill, part of the corporate-legal plugin in Anthropic's claude-for-legal repository, gives to Claude in Step 1.